When a fix takes longer than expected, the diagnosis itself is taken to be wrong. The responder should go back to the first checks and repeat them, restoring the branches that were ruled out earlier. For this rule to work, every fix needs a stated time window, and the fictional card-declines reference in Anthropic's oncall-kit repository supplies one for failover and one for rule rollback under its Escalation heading. The same heading says a decline-rate breach reaches page severity when it is sustained, per ONCALL.md.